`user_usage_report`, `user_cost_report`, `usage_report` and `cost_report` are the four usage and cost endpoints of the Claude Enterprise Analytics API. As of May 7, 2026, all four were in public beta. Two of the names begin with `user_` and two do not, and each pair contains one usage report and one cost report. Through this set the API returns token usage and USD cost.